A Safety Case in Enterprise Frontier Safeguards (EFS) comes with 7 days to respond, and those days start when Anthropic sends the case. On Claude Models on Google Cloud (Anthropic managed), where EFS is in beta, your team reviews Safety Cases and connects its bucket under **Safety Case and Transcript storage** in the Claude Console. Monitor that bucket, since the response period is already running from the moment of sending.